A technical writer named Hana is reviewing a colleague's Claude Code plugin and needs to know which settings belong in the block at the top of a slash command file. That block is called frontmatter.

The frontmatter reference in `example-command.md`, part of the example-plugin in anthropics/claude-plugins-official, says commands support these fields:

- `description`: a short description shown in /help
- `argument-hint`: hints for command arguments shown to the user
- `allowed-tools`: pre-approved tools for the command, which reduces permission prompts
- `model`: an override for the model, for example "haiku", "sonnet" or "opus"

The example command itself sets the first three and leaves out `model`. Hana can compare her colleague's file against those four names: `description`, `argument-hint`, `allowed-tools` and `model`.